**Daily Visitor Brief and Visitor Company Brief compared**

The Leadfeeder plugin for Claude has two skills with "brief" in their names, and they answer different questions. Both draw on Leadfeeder, the service that reveals which companies are visiting a user's website and how closely they match the user's ideal customer.

| | Daily Visitor Brief | Visitor Company Brief |
|---|---|---|
| Identifier | `daily-visitor-brief` | `visitor-company-brief` |
| Scope | The companies visiting the website | One named company |
| Output | A prioritised daily brief | A deep, structured company brief |
| Ordering or contents | Ranked by ICP fit and engagement signal | Firmographics, engagement history, contacts on file, recent intent signals, recommended next move |
| Typical request | "what should I work on today" | Research on a company that visited |

ICP stands for ideal customer profile, so the daily ranking combines how well a visitor matches the desired customer with the engagement signal for that visitor. The daily brief surfaces high-intent accounts across the site. The company brief starts from a name that the user supplies and includes a recommendation for what to do next.

Once the plugin is installed and the user has signed in with their own Leadfeeder account, the user describes the need, and the marketplace listing says that Claude picks the right skill. Asking about today's visitors points to the first brief, and asking about a specific visiting company points to the second.